**I'm brand new to this. I just want Claude's reply to appear in my terminal bit by bit from a Ruby script, without learning every event type. What's the simplest way?**

Use the `.text` method in the Anthropic Ruby SDK. Calling `messages.stream` on your client (named `anthropic` below) gives you a `MessageStream`, and `stream.text` iterates over just the text deltas, meaning the small pieces of new text that arrive as the response streams in. Print each one and the reply builds up on screen, with no event matching needed:

```ruby
stream = anthropic.messages.stream(
  max_tokens: 1024,
  messages: [{role: :user, content: "Say hello there!"}],
  model: :"claude-sonnet-5-6"
)

stream.text.each { |text| print(text) }
puts
```

The final `puts` ends the line once the text has finished printing.